**`media_type` in a base64 image block**

`media_type` is a field inside the `source` object of an image block sent to Claude, and it states the format of the encoded file. In the Claude Cookbook transcription examples, written with the Anthropic Python SDK, its value follows the file format. Files ending in .png use `"image/png"`, while files ending in .jpg or .jpeg both use `"image/jpeg"`.

```python
{
    "type": "image",
    "source": {"type": "base64", "media_type": "image/png", "data": base64_string},
}
```

In this block, `base64_string` would hold an encoded .png file.